Rahul teaches an evening coding class and wants one short, runnable example showing his students how to get a picture in front of Claude from Python. Some students have photos saved on their laptops, while others only have links to pictures on the web.

The Claude Cookbook tutorial "Getting started - how to pass images into Claude," by Alex Albert and published March 3, 2024, covers both groups. It uses the Anthropic Python SDK to call the Claude API, and it works through two cases. The first reads a JPEG from disk, converts it to base64 (a way of writing binary data as text), and asks Claude for a sonnet about it. The second starts from nothing but a URL, downloads the picture with the `httpx` library, encodes it the same way, and asks for a two-sentence description. Both cases call the model `claude-opus-5-5`.